# Troubleshooting OAuth callbacks in the MCP Inspector CLI and TUI

The MCP Inspector's command-line client (CLI) and terminal interface (TUI) receive the OAuth authorization code on a local listener, by default `http://127.0.0.1:6276/oauth/callback`. Four problems trace back to that listener.

**The flow fails with `EADDRINUSE`.**
Another process already holds the default port, and only one can hold it at a time, so a second concurrent flow fails. Give each instance its own fixed port with `--callback-url` or the `MCP_OAUTH_CALLBACK_URL` environment variable. If your authorization server supports dynamic redirect-URI registration, you can let the operating system assign an ephemeral port:

```sh
export MCP_OAUTH_CALLBACK_URL=http://127.0.0.1:0/oauth/callback
```

**The Inspector rejects your custom callback URL with an error.**
Look at the host. It must be a loopback host: `localhost`, an address in `127.0.0.0/8`, or `[::1]`. The authorization code arrives over plaintext `http`, which is why any other host is refused. No flag lifts this restriction.

**The redirect URI does not match what you registered.**
The match has to be exact. If you registered `http://127.0.0.1:6276/...` but the Inspector sends `http://localhost:6276/...`, the authorization server sees a different URI, even though both addresses lead to the same listener. Use one spelling in both places.

**The browser shows a page saying that sign-in has not finished.**
The listener ignored the request, because it acts only on the flow in progress. Three kinds of request are ignored: a callback whose `state` value belongs to another flow, a repeat of a callback, and a request to the wrong path. In each case the browser gets the unfinished message rather than a page claiming success.